`data/ca.key` and `data/ca.crt` are the key and certificate of the certificate authority (CA) in the MCP tunnels quickstart on Claude Platform (research preview). This CA signs the certificate with which the proxy terminates inner TLS. One OpenSSL command writes both files, using an RSA 2048 key, 3650 days of validity and three extensions. The macOS/Linux form is:

```bash
openssl req -x509 -newkey rsa:2048 -nodes \
  -keyout data/ca.key -out data/ca.crt \
  -days 3650 -subj "/CN=mcp-tunnel-ca" \
  -addext "basicConstraints=critical,CA:TRUE" \
  -addext "keyUsage=critical,keyCertSign,cRLSign" \
  -addext "subjectKeyIdentifier=hash"
```